An in-house legal team that receives a vendor's contract needs to know where it departs from the team's own positions, how risky each departure is, what wording would fix it and who has to approve it. Anthropic's anthropics/claude-for-legal repository on GitHub handles that job in its Commercial Counsel plugin (directory `commercial-legal`). The instructions for checking an inbound vendor agreement against the team playbook, writing redlines and routing for approval live in the skill named vendor-agreement-review, defined in `commercial-legal/skills/vendor-agreement-review/SKILL.md`.